**I put `https://*.example.com` in my MCP App's `frameDomains`. That covers plain `example.com` too, right?**

It doesn't. When Claude reads the `frameDomains` list of origins that an MCP App view embeds, a wildcard entry matches only hosts below the domain, never the bare host. To embed `example.com` itself, give it its own entry:

```json
"frameDomains": ["https://*.example.com", "https://example.com"]
```

Wildcards can include a port if your subdomains use one, as in `https://*.example.com:8443`.

Check your connector type before relying on wildcards at all. For a custom connector, meaning one that a user adds to Claude by URL, you have to declare each site individually, with no wildcard.